Claude Code, as Anthropic describes it for higher education, lets users write and debug research code directly in a terminal or an IDE (integrated development environment). Claude works through analysis scripts, data pipelines and computational problems, and explains its reasoning while doing so. Anthropic adds that students in courses across disciplines get a collaborator to build understanding.